**One account in our Claude organization has the role `managed`, and my sign-out request for it was rejected. How do I figure out which credential to use instead?**

Read the error message, because it says which keys and tokens can sign that member out. The Claude API's Sign Out User endpoint, `POST /v1/organizations/users/{user_id}/sign_out`, returns `403` with `cannot_sign_out_managed_member` when the member has the `managed` role and the API key or token in your request cannot sign them out.

The code itself sits in `error.details.error_code` of the response body. When you retry with a different credential, keep the header `anthropic-beta: admin-user-sign-out-2026-10-08`, since the endpoint is in beta for Claude Enterprise organizations and returns `400` without that header.